**Q:** Model picker dropdown, Claude Platform on AWS. Role has `GetModel`. Enough to fill the dropdown?

**A:** Not if you fill it from the model list. On Claude Platform on AWS, AWS IAM maps the two model routes to different actions in the `aws-external-anthropic` namespace. `GET /v1/models`, which returns the list, requires `ListModels`. `GET /v1/models/{id}`, which fetches one model by its ID, requires `GetModel`. A dropdown built from the list needs `ListModels`, and you keep `GetModel` only if the app also looks up an individual model. In CloudTrail, both calls are classified as Data events, the type used for high-volume, data-plane operations.